**Worked problem: how much of a developer's day happened in remote sessions?**

An engineering director wants to see how one developer's Claude Code work divides between remote and local sessions. The data comes from the Claude Code Analytics API, which is part of the Admin API on the Claude API. For one day it returned two records whose `actor` (the user or API key that did the work) is the same person. The figures are illustrative.

| `is_remote` | `num_sessions` | lines added | lines removed | commits | pull requests |
| --- | --- | --- | --- | --- | --- |
| `false` | 5 | 1543 | 892 | 12 | 2 |
| `true` | 3 | 457 | 108 | 4 | 1 |

**Why two rows?** A record describes one combination of dimension values, and `is_remote` is one of the dimensions. `true` marks usage from remote Claude Code sessions and `false` marks local ones, so someone who works both ways appears at least twice.

**Where the numbers live.** All of them are under `core_metrics`. The first row looks like this in JSON:

```json
{"num_sessions": 5, "lines_of_code": {"added": 1543, "removed": 892}, "commits_by_claude_code": 12, "pull_requests_by_claude_code": 2}
```

**Daily totals.** Collect the actor's records and sum them: 8 sessions, 2000 lines added, 1000 removed, 16 commits and 3 pull requests. Sessions here are distinct sessions that the actor initiated, and line counts span all files.

**Remote share.** Remote work accounts for 3 of 8 sessions (37.5%) and 4 of 16 commits (25%).

**Wording the result.** The 16 commits are git commits made through Claude Code's commit functionality, and the 3 pull requests were opened through its PR functionality. The director's summary should therefore say "25% of commits created through Claude Code came from remote sessions" and make no claim about the developer's whole git history.